`CLAUDE_CODE_ENABLE_GATEWAY_MODEL_DISCOVERY` makes Claude Code query an LLM gateway's `/v1/models` endpoint at startup. From the response, Claude Code takes the IDs that contain `claude` or `anthropic` and adds them to the `/model` picker. Include the variable in a rollout when the gateway serves `/v1/models` and you want developers' pickers populated from it.